The project folder control in the Claude Desktop Code tab sits next to the environment selector, and clicking it lets you choose the folder Claude works in. Two cases behave differently. In a cloud session, you select repositories rather than a folder. With a saved local or SSH environment, the folders are already part of the environment, so changing them means editing that environment.